**Q: My tool's `description` has turned into a wall of "for example, call it like this" prose. Is there a dedicated place for that?**

There is: the `input_examples` field of the tool definition in the Claude API. Each entry is a sample input for the tool, and together they show Claude how to call it: when to include optional parameters, which formats to use and how to structure nested inputs. Move the sample calls there, and keep the description for what the tool does and when to call it.

Support depends on the kind of tool. `input_examples` works on user-defined tools and on Anthropic-defined client tools. It does not work on server tools, nor on the computer use and browser use toolsets. No beta header is involved, and each example adds to prompt tokens.